**Q: Our Claude API account dates from well before August 2026. I assumed older accounts were grandfathered out of the new thinking-block check. Is that still true if we move to Claude Fable 5.2?**

No. On Claude Fable 5.2 and Claude Mythos 5.2, preserved thinking applies to every API account, whatever its creation date. Preserved thinking is a Messages API check: a thinking block (Claude's encrypted reasoning record) must come back with the same system prompt, tools, and messages that produced it, and the API returns an error if any of that preceding context was modified.

The exemption you have in mind exists only on Claude Fable 5.1, Claude Opus 5.5, Claude Sonnet 5.5, and Claude Haiku 5.5, where accounts created before August 31, 2026 (00:00 UTC) aren't affected.